**Q: We run a shared gateway between many clients and our MCP servers. Can it cache one response and hand that copy to clients who authenticate with different credentials?**

It can when the result has `cacheScope: "public"`. In Model Context Protocol version 2026-07-28, `cacheScope` is a field on cacheable results, such as `ReadResourceResult` and `ListResourceTemplatesResult`, that states the intended scope of a cached response. The value `"public"` means that the response does not contain user-specific data. Any client or intermediary, with a shared gateway and a caching proxy as typical cases, MAY cache such a response and serve it across authorization contexts.

Check the value on each result before sharing. If it is `"private"` instead, caches MUST NOT be shared across authorization contexts.